A developer at a travel startup has built an itinerary assistant on the Claude API and wants to swap in a rewritten prompt. She has a folder of test requests but no way to turn the replies into scores. What she needs is the grading part of an eval, which is a set of inputs, a way to run the app on each, and a way to grade each output.

Four grading methods exist, roughly cheapest first. A programmatic check uses code, such as an exact match. A pairwise blind comparison has a judge model pick the better of two outputs. A model-graded pointwise rubric has a second Claude call score one output against criteria. A human spot-check has a person grade by hand. She should take the cheapest method that truly measures what she cares about, guided by whether her outputs are constrained or open-ended.